`unrestricted_paths` is an old option of the SDK worker tooling for Claude Managed Agents self-hosted sandboxes, and it is no longer accepted. Code that still passes it raises an error. The replacement is `allowed_roots`, the list of directories that file tools such as `read` and `write` may use beyond the working directory: add each directory the agent needs to that list.